A project in Claude keeps the files and instructions you reuse in one place, and each chat started inside the project uses them. For a marketing team, a brand project means that chats already include the brand guidelines and the approved lines, with nothing pasted in. The brand is only one possible scope: a project can also be made for a single launch or for a long-running campaign.